**Anything the Claude Security triage threw out is a false positive, so I can close those tickets, right?**

Not without looking first. Vulnerability Triage in the Claude Security plugin for Claude Code tests whether the findings in your list hold up against your code, and it puts the ones it rejects under **Not validated** in `FINDINGS-TRIAGE.md`. A rejection can be wrong. The triage is more likely to reject a real finding when your list describes it in only a few words. If your other scanner gives some entries little more than a short label, those carry the higher risk. Read through **Not validated** yourself before you treat any of its entries as dismissed.